**The Managed Agents beta and self-hosted sandboxes**

The Managed Agents beta includes self-hosted sandboxes, which run a Claude agent's tool calls in infrastructure you control. Its beta header is `managed-agents-2026-04-01`. Three platforms offer self-hosted sandboxes, each with beta status: the Claude API, Claude Platform on AWS, and Claude Models on Google Cloud (Anthropic managed). On the Google Cloud platform, you write your own worker to serve the environment's queue.